**Q: New to Claude Code here. What would I realistically use computer use for in the CLI?**

Use it for work that needs a graphical interface, where you would otherwise leave the terminal and do things by hand. Computer use lets Claude see your screen, click, and type. Typical jobs:

- **Native apps:** Claude writes a Swift macOS menu bar app, compiles it, launches it, and clicks every control.
- **Layout bugs:** say "the modal is clipping on small windows," and Claude resizes the window, reproduces and screenshots the bug, patches the CSS, and verifies the fix.
- **GUI-only tools:** design tools, hardware control panels, the iOS Simulator, or proprietary apps with no CLI or API.

The CLI feature needs macOS 14 or later and an interactive session. It covers Pro, Max, and Ultra plans, with Team and Enterprise in public beta.